**I remember cloud sessions lagging by minutes before noticing that CI went green on a PR. Is that still how Claude Code on the web behaves?**

That delay was largely reduced. In Claude Code on the web, a cloud session can watch a GitHub pull request, and it could previously take up to three minutes for Claude to hear that the pull request's checks had passed. With Claude Code 2.1.359 (January 5, 2027), Claude began usually hearing about passing checks within seconds.

"Usually" is part of the description, so a slower notification can still happen. The improvement was stated for checks that have passed on a GitHub pull request that a cloud session is watching.